**Q: Everyone says "be explicit" in prompts. Concretely, how?**

Anthropic's "Best practices for prompt engineering for 2026" turns that advice into four practices. Lead with a direct action verb such as "Write," "Analyze," "Generate," or "Create." Skip preambles and get straight to the request. State what the output should include, not just what the model should work on. Finally, be specific about the quality and depth you expect. All four belong to the technique the article calls "Be explicit and clear," which asks for simple, unambiguous language that states what you want directly instead of leaving the model to infer it.